A developer who has already configured a Workload Identity Federation profile (a named configuration file) for the Anthropic SDK gets authentication in two more tools without extra work. This works because they share one order for resolving the active profile name, going from `ANTHROPIC_PROFILE` to `<config_dir>/active_config` to `default`. The tools that honor this order are the Claude Agent SDK and Claude Code.